**Architecture decision record: two Python services on AKS, two sources for the Entra token**

*Context.* Two services on Azure Kubernetes Service (AKS) will call `claude-opus-5-6` through the Claude API using Entra Workload Identity. Authentication takes two hops. The workload's code, or the Azure Identity library, redeems the Kubernetes-projected token at `AZURE_FEDERATED_TOKEN_FILE` for a Microsoft Entra access token. The Anthropic SDK handles the rest once it has `identity_token_provider`: the exchange at `POST /v1/oauth/token` and the refresh loop. Service A already uses the Azure Identity client library, and service B does not.

*Decision for A.* Get the Entra token from `DefaultAzureCredential` with the scope `api://<APP_ID>/.default`, where `<APP_ID>` is the client ID of the Claude API audience app registration. The library performs the Entra exchange from `AZURE_FEDERATED_TOKEN_FILE`, `AZURE_CLIENT_ID`, and `AZURE_TENANT_ID`.

*Decision for B.* Write a function, `fetch_entra_token_via_federation`, that reads the projected file and requests an Entra token every time it runs.

*Shared wiring,* shown with B's function:

```python
import os
import anthropic
from anthropic import WorkloadIdentityCredentials

client = anthropic.Anthropic(
    credentials=WorkloadIdentityCredentials(
        identity_token_provider=fetch_entra_token_via_federation,
        federation_rule_id=os.environ["ANTHROPIC_FEDERATION_RULE_ID"],
        organization_id=os.environ["ANTHROPIC_ORGANIZATION_ID"],
        service_account_id=os.environ["ANTHROPIC_SERVICE_ACCOUNT_ID"],
        workspace_id=os.environ.get("ANTHROPIC_WORKSPACE_ID"),
    ),
)

message = client.messages.create(
    model="claude-opus-5-6",
    max_tokens=1024,
    messages=[{"role": "user", "content": "Hello from Azure"}],
)
```

*Consequences.* Service A supplies its library-issued token through the same argument. The function object itself is handed over, because the SDK calls a provider again for each refresh wherever the option takes one. A rewrite in another language would use `identityTokenProvider` (TypeScript), `option.WithFederationTokenProvider()` (Go), `IdentityTokenConfig` (Java), `IdentityTokenProvider` (C#), `identityProvider` (PHP), or `.identity_token()` (Rust).